A fetch that Claude makes with its WebFetch tool is not necessarily unauthenticated. In Claude Code sessions behind a self-hosted Agent Proxy, the proxy inserts the credential for a host into WebFetch requests too. Administrators who don't want this tool used can disable it by listing `WebFetch` under `permissions.deny` in the managed settings that reach their sessions.